# When a Claude usage figure can be trusted

A number from the Usage and Cost Analytics API (beta; `GET /v1/organizations/analytics/usage` for tokens and `GET /v1/organizations/analytics/cost` for USD) describes what had been processed when the request ran. Data usually refreshes within 4 hours of the traffic it describes, and the delay can stretch to 24 hours. The legacy Usage and Cost API keeps a different rhythm: its usage data typically shows up within about 30 minutes, and its cost data is daily.

Each Analytics response carries a `data_refreshed_at` timestamp. Usage later than that moment is absent or incomplete. The timestamp promises nothing about earlier usage, which might also be missing or partial. If no part of the requested range has data available, the field is `null` and `data` holds nothing. Values can also change afterwards, and no fixed date exists after which a month counts as final.

This matters most for time series. The parameter `time_bucket_width` replaces the legacy `bucket_width`, which defaulted to `1d`. The new parameter has no default, so leaving it out yields totals for the whole range, while `time_bucket_width=1d` yields daily rows. The Analytics cost endpoint accepts `1h` and `1m` buckets as well, along with every filter.

A day without usage simply has no row, so an absent day is ambiguous. A report that imitates the legacy daily output requests `time_bucket_width=1d` with the old `group_by[]` values, pages with `limit=1000`, groups the rows by `starting_at`, and writes zeros for the gaps. Recent days are the exception: their data might still be on the way, so they should stay unfilled. Adding `order_by=time&order=asc` returns the days chronologically.